Rebuilding from nothing is what an auction-catalog company's engineer expects when Anthropic's check says that his Google Cloud Storage bucket was made from an older file. An update is enough.

This is customer-owned storage in Enterprise Frontier Safeguards (beta) on Claude Platform. When **Test setup** in the Claude Console, or the Admin API's activate request, reports an earlier setup template, he does this:

1. Add any new Anthropic accounts in each place where he listed Anthropic's accounts.
2. Click **Finish setup**, enter the project's ID, and download the Terraform file over the old one in the existing folder.
3. Run `terraform init`, then the apply command with the same values.
4. Wait 10 minutes, then click **Test setup** or activate again.

Step 3 has a stop condition: if the plan fails, or would destroy or replace anything, he answers `no` and contacts his Anthropic account team.